**I tidied up by archiving old sessions, and now good runs of my Claude Code scheduled task say Cancelled. Did I break something? How's that different from Failed?**

Nothing is broken. For Claude Code cloud scheduled tasks (research preview), **Cancelled** means the run didn't fail and its session was archived. Archiving the session of a run that succeeded changes that run to **Cancelled**, and nothing in the task needs to change.

**Failed** is a different outcome: the session didn't finish normally. It might have stopped unexpectedly, ended on an error, or been archived before the run started. On the **History** list, a failed run's row ends with **Error**. Open such a run and read its transcript to see what happened.